**`userIdentity.principalId` ends in `:anthropic-cmek`. What is this?** *It's in the CloudTrail events for the encryption key we attached to a Claude workspace.*

That suffix matches the identity Anthropic uses to call a customer-managed key, meaning a key that you create in your own key management service and register for Enterprise Frontier Safeguards (EFS, in beta on Claude Platform). In AWS CloudTrail, Anthropic's identity shows two values: `userIdentity.accountId` is `915198916910`, and `userIdentity.principalId` ends in `:anthropic-cmek`. Check both on the events you found. These calls appear once the key takes effect, though not one for each API request. Should a call from outside your team show any other identity, contact your Anthropic account team.